**We're about a week from shipping our first Zoom integration, and I'm honestly not sure what we've forgotten. What should we check before launch?**

The testing guide in the Zoom plugin, a partner-built Claude plugin in Anthropic's knowledge-work-plugins repository, has a "Before Going Live" checklist with eight items:

1. Test the OAuth flow end-to-end.
2. Verify webhook signature validation.
3. Test with multiple user types.
4. Handle rate limiting gracefully.
5. Test error scenarios.
6. Verify recording download permissions.
7. Test the SDK on all target platforms.
8. Load test with the expected user volume.

Together they cover authorization, incoming webhooks, user roles, failure handling, recordings, platform coverage and scale. For load testing, the target is the number of users you expect to serve.